Higgsfield AI, the creative production platform powered by Claude, is available through the Claude Marketplace. An organization that already has an Anthropic commitment can apply that commitment to the purchase. The listing invites organizations to contact the team to find the right path for them.